**Q: Trust policy for a Claude Tag AWS role: is matching on audience enough to limit it to my org?**

No. For AWS roles in Claude Tag's federated agent access, the audience of the identity token that Claude presents is always this value:

```
sts.amazonaws.com
```

That audience is the same for every organization, so a condition on it alone doesn't tell your organization's tokens apart from another's. Condition the role's trust policy on the token's `sub` (subject) claim as well as the audience. Keep both conditions in the policy: the audience set to `sts.amazonaws.com`, and the subject that you intend to authorize.